**Both of my failing conversations show kind `blocks_removed`. One says `rolling_truncation`, the other `tail_kept`. Aren't those the same thing?**

They are separate preserved-thinking breaks on the Claude API, and the difference is whether the first message survives.

`rolling_truncation` means the oldest turns were dropped whole, as a sliding window does. The `prefix_diff.py` script shows `messages[0..k] removed`, and the code often looks like `messages[-N:]`.

`tail_kept` means a run of older turns was removed while `messages[0]` stayed intact and the newest turns were sent verbatim. The script shows `messages[i..j] removed`. It comes from keep-tail compaction or keep-first truncation.

In both cases the history before the retained `thinking` blocks changed, which is why they no longer verify.